**Can I create a few user profiles now and consolidate to one later?**

*We're leaning toward having one user profile cover our whole app when we offer Enterprise Frontier Safeguards on Claude Models on Google Cloud (Anthropic managed). Meanwhile I'd like to make a couple of profiles to try out the onboarding calls. Fine?*

Wait on those. On Claude Models on Google Cloud (Anthropic managed), a company that wants one user profile for its whole application under Enterprise Frontier Safeguards (EFS) has to ask its Anthropic account team before it creates any user profiles. "Any" includes the couple you want for trying things out, so raise the single-profile plan with the team first. This ordering also applies to companies offering EFS on Claude Platform on AWS.